Opening one of the librarian agent's notes in an orchestra's sheet-music tool shows the text, but the search index built from the full listing has only filenames. The developer suspects a bug.

The behavior comes from two different defaults. Claude Managed Agents memory stores (public beta, `agent-memory-2026-07-22` header) keep text files across sessions, and their read calls use a `view` parameter. `memories.list` defaults to `"basic"`, which returns metadata only. `memories.retrieve` defaults to `"full"`, which includes the content. The indexer has to ask for content explicitly, as in this Python loop:

```python
for m in client.beta.memory_stores.memories.list(store.id, path_prefix="/", view="full"):
    if m.type == "memory":
        print(m.path, m.content)
```

The single-note screen needs no change, since `retrieve` already supplies `content`. For that reason, `view` matters mainly on list endpoints.